Six separate proposals to change annotations in the Model Context Protocol (MCP) were in play as of 2026-04-20. These proposals, called SEPs, were independent of one another, and while every one addressed a real problem, a coherent view that cut across all of them was missing. That gap is what the MCP Tool Annotations Interest Group was chartered to fill, as a dedicated group able to look at the annotation proposals together.